Dragging a `.mcpb` file into Claude Desktop, or alternatively setting things up by hand in Claude Desktop settings, installs the server that provides trial search and trial detail tools for protocol work. Verification is built in, since the workflow's Step 1 checks MCP connectivity automatically at startup. The component being installed is the clinical trials MCP server, which the clinical-trial-protocol-skill from Anthropic's Life Sciences Marketplace for Claude Code lists as required.